Charm Industrial's leadership launched a company-wide AI initiative six months before Anthropic's case study on the carbon removal company, and the case study says it transformed the company's culture. Employees share AI discoveries in dedicated Slack channels, and teams across the organization experiment with new use cases and learn from each other's successes. Head of Product Kevin Niparko said: "We've eliminated much of the routine work that consumed our scientists' time, allowing them to focus on advancing our carbon removal technology."